Every listing on a real-estate portal stores a web link to its floor plan, and an agent wants a short written summary of each layout. The first draft of the script downloaded each plan, converted it to text-encoded bytes and attached that.

Since the plans already have addresses, the Claude API can take the link itself. In the TypeScript SDK, an image block whose `source` has `type: "url"` and a `url` goes in the user message's `content` array, with a text block after it carrying the instruction.

```typescript
const response = await client.messages.create({
  model: "claude-opus-5-6",
  max_tokens: 16000,
  messages: [
    {
      role: "user",
      content: [
        {
          type: "image",
          source: { type: "url", url: "https://example.com/image.png" },
        },
        { type: "text", text: "Describe this image" },
      ],
    },
  ],
});
```

The download-and-encode step can be deleted from the script.